Design and Slides, the Claude Desktop features in Claude for Government for making designs (such as mockups, posters, and web pages) and slide decks with Claude, are in beta. They start out off and stay off until the organization's administrators turn them on. They also have a minimum app version: Claude Desktop 6.6395.0 or later is required.